A youth soccer league's registrar finds problems in this season's Jotform signup. One question confuses parents, a field about last year's uniforms is no longer needed, and a question about preferred practice days is missing. Starting over makes little sense when the form already exists.

The Form Creator plugin for Claude includes a skill for this, `edit-form`. According to the plugin's marketplace listing, it changes an existing form, such as by adding, removing or rewording questions and fields. It can also change the form's conditions, design, settings or notifications.

The registrar would ask for the three changes: reword the confusing question, remove the uniform field and add the practice-day question. If the board sent its revisions as a document, the skill can also make changes from an uploaded file.